Claude Haiku 4.5 does not run the preserved-thinking prefix check, while Claude Haiku 5.5 does, so a harness that edits conversation history can begin to fail after moving between them. The check is the Claude API's test that content before a replayed `thinking` block is unchanged. On 2026-10-14, an edited history on Claude Haiku 5.5 gave a 400 with `prefix_mismatch_behavior` set to `"error"`, a `prefix_binding_mismatch` drop with `"drop_block"`, and a `thinking_mismatch_allowed` entry with the field unset.